No download link and no end time yet: that is what a sample reply to canceling a batch in Claude's Message Batches API looks like. The batch still counts both of its requests as in flight, while two fields reveal that the cancellation was registered. An excerpt of the JSON:

```json
{
  "processing_status": "canceling",
  "request_counts": {"processing": 2, "succeeded": 0, "errored": 0, "canceled": 0, "expired": 0},
  "ended_at": null,
  "cancel_initiated_at": "2024-09-24T18:39:03.114875Z",
  "results_url": null
}
```

The evidence of the cancel lies in `processing_status: "canceling"` and the populated `cancel_initiated_at` timestamp.